**Q: What does the Kpler connector give Claude on port congestion, fleets and freight?**

The Claude marketplace listing for the Kpler MCP connector shows eight tools in these areas:

- `kpler_get_congestion_series`
- `kpler_get_congestion_vessels`
- `kpler_get_fleet_development_series`
- `kpler_get_fleet_development_vessels`
- `kpler_get_fleet_utilization_series`
- `kpler_get_fleet_utilization_vessels`
- `kpler_get_freight_fixtures`
- `kpler_get_freight_metrics_series_alt`

Congestion, fleet development and fleet utilization each come as a pair, with one name ending in `_series` and the other in `_vessels`. The two freight tools break that pattern: one is named for fixtures, and the other, for freight metrics, ends in `_series_alt`. Claude's access to Kpler's data through all eight is read-only.